**Git Bash speed on slow Windows PCs**

Bash command speed in Claude Code on Windows was improved in version 2.1.348, released December 15, 2026, for some slow PCs where Git Bash takes over 10 seconds to start. The speedup brought a new requirement on those machines: `ssh` now needed an SSH agent to use keys protected by a passphrase.